**Deferred features are scheduled, not dropped**

So that "not in v0" reads as "scheduled for v1" and never as "cut", anything a founder's job wants but does not need on the first pass gets a numbered slot (v1, v2, …) with the mechanism that will deliver it. Primitives that the core job depends on and that can be wired right away, such as a vault whose credential is already available, go straight into v0, even multiagent. The numbered list is called NEXT-DIRECTIONS, and the rule belongs to the launch-your-agent skill for Claude Managed Agents.